# Configuration review: three mistaken assumptions in an Enterprise Admin Console change

An administrator proposed changes to a Claude Desktop 3P deployment managed in the Enterprise Admin Console, Anthropic's hosted configuration tool. The review comments follow each line of the proposal.

> "Deleted the last entry in **Allowed workspace folders** so users can open any folder."

**Comment:** This has the opposite effect. After the final entry is removed from a saved list, the list remains set with nothing in it, and it allows no folders. Select **Not set** in that row to lift the limit. **Allowed plugin MCP servers** behaves identically.

> "No action on marketplaces, since Anthropic's is there from the start."

**Comment:** Claude Desktop adds neither Anthropic's nor Salesforce's plugin marketplace by itself. Open the **Plugins** page under **Organization settings > Desktop 3P**, use the **Add** menu, and choose from **Curated by Anthropic** or **From partners**.

> "Added a new restriction on **Capabilities**, so all devices are covered as of the save."

**Comment:** **Capabilities** is the right place for Unified Claude and Code, allowed folders and hosts, permission modes, tool policy, the built-in browser, users' own skills and plugins, skill scanning, Design and Slides, organization instructions, and **Claude.ai data import**. Coverage isn't guaranteed by saving, though. A setting works only on Claude Desktop releases that support it, and a device on an earlier release picks up a new restriction only once it updates. Look up the key in the configuration changelog, which names the release that added it, and compare that with the versions on the fleet.